Should you register a customer with Anthropic again before each Claude API call? No. Registration happens once per end customer, when you create that customer's user profile. The step you repeat is sending the identifier that Anthropic returned, on every request made for that customer, so the requests are attributed to them. That identifier begins with `uprof_`, is opaque, and contains none of the details that you supplied when creating the profile.